**I remember Anthropic showing off something called Imagine with Claude a while back. Are the interactive charts in Claude's chat related to that, or am I mixing up two things?**

They are related. The in-line interactive charts, diagrams and visualizations that Anthropic brought to Claude's chat conversations in beta on March 12, 2026 are a version of Imagine with Claude. Anthropic had previewed Imagine with Claude the previous fall, describing it as "a new way for Claude to build visuals in real time, without any code." The preview came first, and the March 2026 announcement carried a version of that feature into chat, where the visuals appear within Claude's responses.